`sandbox.allowNestedUserNamespaces` is turned on by setting it to `true` inside the `sandbox` object of a user or managed Claude Code settings file:

```json
{
  "sandbox": {
    "enabled": true,
    "allowNestedUserNamespaces": true
  }
}
```

With this configuration, sandboxed commands on Linux and WSL2 can create user namespaces. It needs Claude Code v2.1.305 or later, and a `true` placed in a project's settings files is ignored. Bash sandboxing becomes looser, so code from a sandboxed command can end up running outside the sandbox.